**I'd like a playback feature that re-types an agent's finished reply exactly as it streamed. Which Managed Agents endpoint returns the original chunks?**

None does. In Claude Managed Agents, those chunks are live-preview events: `event_start` announces an upcoming event and `event_delta` carries incremental text. Both exist only on the live SSE stream and are never persisted. You won't find them in `GET /v1/sessions/{id}/events`, and no thread's event history contains them either. A client that missed some deltas has no way to request them again.

What history does hold is the buffered `agent.message`, the authoritative record emitted once the model request finishes. Build the playback from that message's content, and accept that the original chunk boundaries can't be fetched from the platform afterward.